# Tools in the Model Context Protocol

The Model Context Protocol (MCP), in specification version 2026-07-28, lets a server expose tools: operations that a language model can invoke to interact with an external system. Querying a database, calling an API and performing a computation are typical jobs for a tool. A name identifies each tool uniquely, and metadata describing its schema accompanies it.

MCP designs tools to be model-controlled. The language model can discover them and invoke them automatically, drawing on its understanding of the context and on the user's prompts. This is a design intent, and the protocol mandates no specific user interaction model. An implementation is free to present tools through whatever interface pattern suits its needs.

Model control comes with a safety expectation. For trust, safety and security, a human SHOULD always be in the loop with the ability to deny a tool invocation. Three recommendations for applications support that goal. Applications SHOULD provide UI that makes clear which tools are exposed to the AI model, insert clear visual indicators when tools are invoked, and present confirmation prompts to the user for operations.

On the server side, tool support has to be announced. A server that supports tools MUST declare the `tools` capability:

```json
{
  "capabilities": {
    "tools": {
      "listChanged": true
    }
  }
}
```

The `listChanged` field tells clients whether the server will emit notifications when its list of available tools changes. In the declaration above, `true` says that it will.